**Two routes from an uploaded file to Claude: Messages API and Managed Agents**

Once a file has been uploaded through the Claude Files API, Anthropic stores it and returns an identifier called a `file_id`. Two different APIs can then put that file to work, and they differ both in mechanics and in reach.

The first route is the Messages API. A request names the file by its `file_id` inside a `document`, `image` or `container_upload` block, so the content does not have to be sent again with each call. This route has the wider reach. It is available on all four platforms that support the Files API: the Claude API, Claude Platform on AWS, Claude Models on Google Cloud (Anthropic managed), and Microsoft Foundry (hosted on Anthropic).

The second route is Managed Agents, where an agent works in a session that has a sandbox. Uploaded files can be mounted there as read-only session resources under `/mnt/session/uploads`, or cited by `file_id` in an `image` or `document` block of a `user.message` event. Anything the agent writes to `/mnt/session/outputs/` can be downloaded with the Files API. Three platforms offer this route: the Claude API, Claude Platform on AWS, and Claude Models on Google Cloud (Anthropic managed). Microsoft Foundry (hosted on Anthropic) is not one of them.

Model choice does not narrow either route. Wherever a platform supports the Files API through the Messages API or through Managed Agents, that support extends to all models. File type is a separate question: a `file_id` in a Messages request works on models that support that type of file. Images are supported on all current Claude models, while PDFs and file types used with the code execution tool have their own model support.